**Q: I can't find `:admin` versions of the Zoom Team Chat scopes for scheduled messages, pins or bookmarks. Are they really plain-only?**

That matches the granular OAuth scope reference in the Zoom plugin of Anthropic's knowledge-work-plugins repository, where these six endpoints each list one scope and no `:admin` variant:

- List scheduled messages: `team_chat:read:list_scheduled_messages`
- Delete a scheduled message: `team_chat:delete:scheduled_message`
- List pinned history messages of a channel: `team_chat:read:list_pinned_messages`
- Perform operations on a channel's message: `team_chat:update:pin_message`
- List bookmarks: `team_chat:read:list_bookmarks`
- Add or remove a bookmark: `team_chat:update:bookmark`

One update scope handles both adding and removing a bookmark. Other message endpoints, such as sending or deleting an ordinary message, do come in both plain and `:admin` forms.